A team lead wrote a small program that prints the status line for Claude Desktop sessions, deployed through the managed key `sessionStatusLine`. He wants developers to see what a session has cost so far, but his program finds no cost value in its input.

Claude Desktop v5.1231.0 (2026-11-10) made the `sessionStatusLine` program also receive `cost.total_cost_usd`. The field arrives only while `inferenceModelPricingEnabled` is on.

He checks two things: devices must run v5.1231.0 or later, and `inferenceModelPricingEnabled` must be on in the managed configuration. Then his program reads `cost.total_cost_usd` and shows it in the line. Because the value is not sent where pricing is off, he writes the program to leave out the cost when the field is missing.